A reviewer has told Tomás, a PhD student, that attractive plots are not enough and that his merged single-cell dataset needs numbers showing how well it was integrated. For a quantitative score, the scvi-tools skill in the bio-research plugin (anthropics/knowledge-work-plugins) turns to scib-metrics in its sysVI batch-correction reference. Tomás imports the `Benchmarker` class, builds it on his AnnData object and calls `benchmark()`.

```python
from scib_metrics.benchmark import Benchmarker

bm = Benchmarker(
    adata,
    batch_key="system",
    label_key="cell_type",
    embedding_obsm_keys=["X_integrated"]
)

bm.benchmark()
```

The `batch_key` points to `system`, the column recording which technology or study each cell came from. The `label_key` points to the cell type annotations. The `embedding_obsm_keys` list names the embedding being scored, here `X_integrated`, where the reference's workflow stores the trained model's latent representation.